For finding customer records in Chargebee, Claude has four tools available through a marketplace plugin. Fetching by email is named in `customer_lookup-fetch_customers_via_email_tool`, and fetching by company in `customer_lookup-fetch_customers_via_company_tool`. Listing is covered by `customer_lookup-list_customers_tool`, while `customer_lookup-retrieve_customer_tool` is the retrieval tool. Together they form the customer lookup group of the Chargebee plugin for Claude.